**Is there an event that reports running cost for a Managed Agents session, and what's in it?**

Yes, Claude Managed Agents (beta) emits `session.usage`, a snapshot of the session's cumulative usage and tracked list cost (its consumption priced at public list rates). The event contains:

- the session's token totals
- `list_cost`
- `active_seconds`, the session's running time
- `server_tool_use` request counts, namely `web_search_requests` and `web_fetch_requests`
- `budget`, when the session has one

You can find it in two places: the events list and the session stream. The values are cumulative, so each event gives the session's totals up to that point. On a budgeted session, one event lets you compare `list_cost` with the cap.